**Where does the beta header go in the Python SDK if I want thinking between tool calls with a manual budget on Claude Sonnet 4.6?**

Call the beta namespace of the Anthropic Python SDK, `client.beta.messages.create`, and list the header in `betas`. This turns on interleaved thinking for manual extended thinking in the Claude API. Below, `calculator_tool` and `database_tool` are your tool definitions:

```python
import anthropic

client = anthropic.Anthropic()

response = client.beta.messages.create(
    model="claude-sonnet-4-6",
    max_tokens=16000,
    thinking={"type": "enabled", "budget_tokens": 10000},
    tools=[calculator_tool, database_tool],
    messages=[
        {
            "role": "user",
            "content": "What's the total revenue if we sold 150 units of product A at $50 each?",
        }
    ],
    betas=["interleaved-thinking-2025-05-14"],
)

for block in response.content:
    match block.type:
        case "thinking":
            print(f"Thinking: {block.thinking}")
        case "tool_use":
            print(f"Tool call: {block.name}({block.input})")
        case "text":
            print(f"Response: {block.text}")
```

Read each block by its `type`: `thinking` blocks expose `block.thinking`, `tool_use` blocks expose `block.name` and `block.input`, and `text` blocks expose `block.text`. The header is deprecated on Claude Sonnet 4.6, though it works.